**Q: Can I point my Python client at our cloud provider and call the ZDR eligibility list methods there, like we do for inference?**

No. The requests that fetch Anthropic's zero data retention (ZDR) eligibility list work only on the Claude API. A company that serves Claude through a cloud platform sends them from its organization on the Claude API.

In the Python SDK, both calls are under `client.beta.user_profiles.eligibility_lists`: `.list()` finds versions and `.download()` fetches a version's file. Both need the `platform-efs-attestation-2026-11-05` beta, which the SDK and the CLI send for you.

```python
client = anthropic.Anthropic()

page = client.beta.user_profiles.eligibility_lists.list(
    policy="efs_edc_20261119",
    limit=1,
)
```